Claude Cowork, the desktop application where Claude works across local files and connected apps, is the product that Anthropic's legal industry guide recommends when work spans multiple files, multiple apps or multiple steps. The guide gives three examples: reviewing every contract in a data room, comparing third-party paper against the firm's playbook, and drafting a PIA (privacy impact assessment) from a folder of prior assessments.